Following the Claude Cookbook's Text to SQL guide (September 23, 2024) calls for two API keys, one for Claude and one for Voyage. The Python notebook supplies them as environment variables, and the reader swaps their own keys in for the placeholder values.

```python
import os

# Set your Claude API key
os.environ["ANTHROPIC_API_KEY"] = "YOUR_ANTHROPIC_API_KEY"
os.environ["VOYAGE_API_KEY"] = "YOUR_VOYAGE_API_KEY"
```

The Claude key goes in the variable named `ANTHROPIC_API_KEY`, while the Voyage key is stored under `VOYAGE_API_KEY`.